The Claude Console and the Admin API are the two routes for setting up customer-owned storage on Amazon S3, the Enterprise Frontier Safeguards (beta) feature that keeps a workspace's Sealed Safety Data in your own bucket. The Admin API route is the useful one for scripted setups and for organizations with many workspaces to manage. It handles most of the steps but not all of them: the setup file still has to come from the Claude Console.